**I assumed the Anthropic and Google Cloud webinar on MCP and A2A was mostly a conceptual talk about protocols. Am I wrong?**

You are. The on-demand webinar "Deploying multi-agent systems using MCP and A2A with Claude on Vertex AI," presented by Anthropic and Google Cloud, is described as a deep dive into practical implementation. It deals with building multi-agent systems using two standards, Model Context Protocol (MCP) and the Agent-to-Agent protocol (A2A), with Claude on Vertex AI. The presenters rely on live demonstrations and real-world examples, and through them they show what the two standards enable between agents. The capabilities named are tool integration, context sharing and task delegation, and the webinar's description says it showcases more beyond those three.